`claude_project_id` or a Project tag can share `group_by[]` with another dimension on the Claude API's beta endpoint `GET /v1/organizations/analytics/usage`, under three conditions. The time buckets must be daily or absent, the request must include `ending_at`, and the date range must be no longer than 3 days. A parent organization's API key can't group this way at all. The `claude_project_id` dimension identifies the claude.ai Project and is for Claude Enterprise organizations only.

```
GET /v1/organizations/analytics/usage?starting_at=2026-03-01T00:00:00Z&ending_at=2026-03-04T00:00:00Z&time_bucket_width=1d&group_by[]=claude_project_id&group_by[]=model
```